# William Bondurant and the Case for AI at RAINN

RAINN, the Rape, Abuse & Incest National Network, connects survivors of sexual violence with confidential support through its National Sexual Assault Hotline and online services. Its CTO, William Bondurant, told Anthropic in an interview that he arrived already persuaded about AI. He came up through America Online in the late nineties and early 2000s, moved to Amazon Web Services, and then built out the AI network for Facebook. Across those jobs he watched dial-up give way to broadband, on-prem systems move to virtualization and then cloud, and AI arrive inside AWS and Facebook. "By the time I came over to RAINN, I didn't need any convincing to implement AI," he said.

His argument for the technology rests on capacity. Each channel RAINN adds, such as Signal or WhatsApp, brings in more contacts, so staffing of support specialists has to grow to match. Bondurant said solutions like Claude Code let the technology scale rapidly while RAINN stays cost efficient enough to scale its contact agents. In his words, "Every efficiency on the tech side is capacity we can put back into people."

Claude is also used outside engineering. RAINN's communications team relies on Claude connectors to fast-track work ranging from presentations to creative briefs, and Bondurant said Cowork now schedules his meetings, so he no longer does it himself.

He did not dismiss stakeholder worries. He described two as very real: headlines about layoffs or replacing people, and the documented, dire danger of using AI to replace humans in crisis intervention. His response has been to keep the framing on automation rather than replacement, with technology doing more so that the mission has more human connection, not less.